Certain sandbox requests are rejected no matter whose API key they carry, while others are rejected only for a key owned by an organization different from the session's. Updating an environment belongs to the first kind, and a Models API request belongs to the second. This two-way split describes the Claude API restrictions on `limited` cloud sandboxes in the Claude Managed Agents beta (header `managed-agents-2026-04-01`), most of which roll out in stages starting December 14, 2026. A call found in neither group can still be rejected, because the listed calls are not exhaustive.